**Seeing which external key configs an organization has**

To see the external key configs set up in your own organization on the Claude API, send a GET request to the organization's external keys path. The operation that handles this request is named List External Keys, and it belongs to the beta organization endpoints. Its results cover the organization of whoever makes the request.

```bash
curl https://api.anthropic.com/v1/organizations/external_keys \
    -H 'anthropic-version: 2026-10-21' \
    -H "Authorization: Bearer $ANTHROPIC_API_KEY"
```